**Design Note: Honoring Explicit Versions in a Claude Model Selector**

Our internal tool lets engineers type a model name and returns a Claude API model ID. The design rule is that a named version that is still served gets its own ID and is not swapped for the newest release. IDs come from a fixed table and are never assembled from user text, because incorrect IDs cause API errors.

**Earlier Opus and Sonnet versions** return directly:

| Typed name | Model ID |
|---|---|
| opus 5.5 | `claude-opus-5-5` |
| opus 5 | `claude-opus-5` |
| opus 4.8 | `claude-opus-4-8` |
| opus 4.7 | `claude-opus-4-7` |
| opus 4.6 | `claude-opus-4-6` |
| sonnet 5.5 | `claude-sonnet-5-5` |
| sonnet 5 | `claude-sonnet-5` |
| sonnet 4.6 | `claude-sonnet-4-6` |

**Earlier Fable and Mythos versions** return their ID plus a hint. "Fable 5.1" yields `claude-fable-5-1` and "mythos 5.1" yields `claude-mythos-5-1`. Both are still served, and the hint says that new work should favor `claude-fable-5-2` or `claude-mythos-5-2` respectively. "Fable 5" yields `claude-fable-5` and "mythos 5" yields `claude-mythos-5`. These older models are served as well, and the hint for each recommends `claude-fable-5-2` for anything new.

**One named model is redirected.** "Mythos preview" returns `claude-mythos-5-2`, because Claude Mythos 5.2 succeeds the deprecated `claude-mythos-preview`. The tool adds that Claude Mythos 5.2 is open to verified organizations only and names `claude-fable-5-2` for everyone else.